# True or false: five claims about data retention in the Claude Messages API

In these answers, ZDR means zero data retention, both Legacy ZDR and the beta EFS ZDR (Enterprise Frontier Safeguards, rated for `api.anthropic.com` only). Legacy ZDR covers a Covered Model, which otherwise requires 30-day retention, only if your organization qualifies.

**"A cache stores prompts, so prompt caching can't be ZDR eligible."**
False. Prompts and outputs are not stored. KV cache representations and cryptographic hashes sit in memory for the cache TTL and are promptly deleted once it expires. Prompt caching is eligible for ZDR and HIPAA readiness.

**"Fast mode keeps ZDR."**
True. ZDR applies regardless of `speed: "fast"`, and fast mode is HIPAA eligible. Both ratings are also "Yes" for citations, `effort`, `inference_geo` (data residency), the `search_results` source, `/v1/messages/count_tokens`, and mid-conversation `role: "system"` messages, which store nothing server-side after the response.

**"Anthropic stores computer use screenshots."**
False. The `computer` toolset or tool is client-side, so screenshots and files are captured and kept in your environment. It is eligible for both arrangements.

**"Every thinking option is HIPAA eligible."**
False. Thinking (`thinking`) and adaptive thinking are eligible for ZDR and HIPAA readiness. Thinking titles (`display: "titles"`) are ZDR eligible only, and the API answers with a 400 error when a HIPAA-enabled organization sends the `thinking-display-titles-2026-12-01` beta header.

**"An EFS ZDR key choice can remove a feature."**
True. With a customer-managed key under EFS ZDR, structured outputs are turned off for Claude Fable and Claude Mythos models.

Before sending protected health information through any feature, check Anthropic's HIPAA Implementation Guide (https://trust.anthropic.com/resources) for what your BAA (business associate agreement) covers.